**Experiment protocol: comparing thinking budgets without distorting cache results**

*Goal.* Compare answer quality at several `budget_tokens` values on Claude Sonnet 4.6 with extended thinking, the deprecated mode that uses thinking type `"enabled"` and a fixed budget. The test conversations use prompt caching.

*Choosing arms.* Every budget must be at least 1,024 tokens and, without interleaving (thinking between tool calls), strictly below `max_tokens`. With `max_tokens` at 10,000, arms of 4,000 and 8,000 are valid. Arms of 512 or 10,000 would each return a 400 error. With interleaving, the ceiling becomes the model's context window, and a budget above it is also rejected with a 400 error.

*Assigning arms.* Give each conversation one budget and hold it for every request. Alternating budgets inside a conversation makes cached messages miss at each switch, and cached tools and system prompts can miss along with them. A measured Claude Sonnet 4.6 conversation, with its breakpoint in the first message, shows the pattern:

1. Budget 4,000: 1,370 tokens written, 0 read.
2. Budget unchanged at 4,000: 0 written, 1,370 read.
3. Budget raised to 8,000: 1,370 written again, 0 read.

A design that flips budgets on every turn would keep repeating step 3 and never reach the read in step 2.

*Adding a baseline.* Claude Sonnet 4.6 also supports adaptive thinking, which makes a useful extra arm. The harness can process both kinds of response in one way, since extended thinking follows adaptive thinking's rules for thinking blocks, display, streaming and billing. If the test includes tools, the rules for thinking with tool use apply to the extended thinking arms too.